**Grouping plugins under an owner**

Claude Enterprise keeps plugins in containers, some belonging to the organization and others personal to individual members. Inside any one container, each plugin name must be unique. Containers also differ in how they are filled. One kind takes uploads made in claude.ai, and if the organization owns it, uploads through the Plugins API as well; its source value is `manual`. The container, with its owner and its source, is what the Plugins API calls a marketplace.